**Are there organization-level settings that rule out message threads, no matter how the request is written?**

There are two. Message threads, the Messages API beta that stores a conversation on the server so that later requests carry only the new messages, are not supported for organizations that have HIPAA readiness enabled or that have Inference hooks enabled. Either one is enough.

The restriction applies to the organization, so sending the `message-threads-2026-08-12` beta header and a well-formed `thread` field doesn't get around it. Such an organization calls `POST /v1/messages` without `thread`, sending the full `messages` along with `system` and `tools` on each turn.